Still holding an approval code that has now failed twice, the developer of an auction-catalog describer wonders whether a third attempt is worth making. The first send timed out, and the second was rejected.

Another attempt isn't the fix. This is the code exchange in Linked billing, a beta feature of Claude Platform OAuth, where the back end trades a customer's single-use code at `auth.claude.com`. When the timed-out try did reach the server, the retry returns `invalid_grant` and changes nothing. The next step is to check whether the auction house is linked. In the Claude Console, the app's **Overview** tab lists linked customers under **Linked customers**. If the auction house isn't linked, the developer starts again from the pushed authorization request, the back-end call that begins the approval flow. A linked customer needs a different recovery, which depends on the requested scopes.